Text hidden in a fetched page can redirect an agent's next steps, and a token left in the sandbox can be sent to an outside host. The first case is prompt injection, where webpages, API responses or other content the agent reads carry instructions. The second reflects that files, tool outputs, credentials and secrets are all able to leave the sandbox. In Claude Managed Agents (beta), both are risks of the cloud environment mode that opens every internet host not on a general safety blocklist, `unrestricted` networking.